`response.Deserialize()` is the awaitable call that recovers the typed object from a raw response in the Anthropic C# SDK. A raw response is what a Claude API call returns when it is prefixed with `WithRawResponse`. The method applies to non-streaming responses, and after `Messages.Create` it yields a `Message`. Streaming raw responses are handled with `Enumerate()`.

```csharp
using System;
using Anthropic;
using Anthropic.Models.Messages;

AnthropicClient client = new();

MessageCreateParams parameters = new()
{
    MaxTokens = 1024,
    Messages = [new UserMessageParam { Content = "Hello, Claude" }],
    Model = Model.ClaudeOpus5_6,
};

var response = await client.WithRawResponse.Messages.Create(parameters);
Message deserialized = await response.Deserialize();
Console.WriteLine(deserialized);
```